**Q: My hook script has printed a block decision on every run for ages and nothing bad ever happened. After updating Claude Code, calls are getting blocked. What changed?**

Claude Code 2.1.326 (November 16, 2026) changed a hook's block decision to hold in more cases. The output in question is this one:

```
"decision": "block"
```

Before that release there were cases where the decision didn't hold, which is how a hook could print it every time without visible effect. The release warned that a hook that always prints one may start blocking calls. Review the script and have it print `"decision": "block"` only for the calls that you want stopped.